# The public surface of a client library in anthropic-sdk-rust

Anthropic's anthropic-sdk-rust repository holds the Rust client library for the Claude API, and its CLAUDE.md file gives contributors a set of design rules that every client library shares, regardless of language. Those rules use the word "helper" in a fixed sense: hand-written public code built on top of the generated client.

The first principle concerns what counts as public. If a user can reach something without going through a private or internal name, it is public, whether or not anyone documented it. New code therefore begins private and is made public only on purpose. A helper, constant or option that only the SDK itself uses stays private even when exposing it would be convenient, since each public name must be supported from the day it appears.

Names are only part of the promise. CLAUDE.md states that runtime behavior is the contract. A change at runtime that users could depend on is breaking even if every signature stays the same and no check detects it. Two further rules protect existing behavior when features arrive. With a new feature switched off, the requests, the responses and the errors must be what they were before the feature existed. Any new implicit behavior must come with a way to turn it off.

Dependencies also reach users. The file asks contributors to avoid a new runtime dependency unless it is absolutely necessary, and an optional integration must not add its dependency for people who don't use it. Where such an optional dependency can be missing at runtime, the code that needs it fails with an error that names the package to install.